**Review of a parallel test plan for Claude Code Desktop's iOS Simulator pane**

The plan relies on the iOS Simulator pane, in public beta on macOS for Pro, Max, Ultra, Team, and Enterprise plans, apart from third-party providers and Enterprise organizations with a HIPAA configuration enabled. It runs two sessions at once and expects no prompts after the device is allowed.

```text
Session A: Build the app and check the onboarding flow on iPhone 17.
Session B: Build the app and test the deep link on iPhone 17.
```

**Comment 1: both prompts name one simulator.** Claude uses a named simulator even if another session is using it, so A and B would share a device. Change session B:

```text
Session B: Build the app and test the deep link on iPhone 17 Pro.
```

**Comment 2: memory won't prevent the boot.** Suppose other sessions hold every running simulator and the Mac is at its limit of about one per 8 GB of memory. Claude still boots a shut-down simulator that you named, or one whose device model or iOS version the task needs. Otherwise it asks before booting another if none comes free while it does other work, on Claude Desktop v18.35363.0 or later.

**Comment 3: approvals can still appear.** Allowing a device removes prompts for tapping, typing, and screenshots. The session's permission mode continues to govern building (`xcodebuild` runs the project's build scripts on the Mac), installing and launching (Claude can run any app it names), and opening a URL (it can carry data off the device). Session B's deep link falls in that last group. Checking on an in-progress build doesn't prompt.

**Comment 4: check sandbox settings.** With Bash sandboxing and strict sandbox mode on, those three actions are refused.